An engineering lead at a logistics software company wants a cheaper model to ask a smarter one for planning help while it reworks delivery schedules. Before committing, he needs to know how mature the capability is and whether it runs where his teams already work: one calls Anthropic directly, another uses AWS, and a third uses Google Cloud.

The capability is the advisor tool, in which a faster executor model consults a higher-intelligence advisor model mid-generation. Its status is beta, and it is offered in beta on three platforms: the Claude API, Claude Platform on AWS, and Claude Models on Google Cloud (Anthropic managed).

Requests must include the beta header `advisor-tool-2026-03-01`. In the Python SDK, the header value goes in the `betas` argument of `client.beta.messages.create`:

```python
betas=["advisor-tool-2026-03-01"]
```